**Q: I want Claude Code to read and edit files in my project but never run shell commands or fetch web pages. Is there one switch for that?**

Yes. Claude Code 2.1.248 added the `--restricted` flag, which you can also turn on with the environment variable `CLAUDE_CODE_RESTRICTED=1`.

```bash
claude --restricted
```

Restricted mode does four things. It removes the built-in tools that run commands or code, along with `WebFetch`, unless you name them in `--tools`. It keeps the file tools inside the working directory. It refuses the `bypassPermissions` mode. Finally, it ignores user, project and local settings files, so configuration you keep in those files won't take effect in a restricted session.